Two items land on a procurement lawyer's desk in one week: a supplier's contract for an AI service, and newly published guidance from a regulator. She needs to know where the contract departs from what her company accepts, and where company policy falls short of the guidance.

The `ai-governance-legal` plugin in Anthropic's claude-for-legal repository has a command for each job:

```
/ai-governance-legal:vendor-ai-review [vendor/file]
/ai-governance-legal:reg-gap-analysis [regulation]
```

The first is an AI-specific contract review that checks a vendor AI agreement against the team's governance positions. The second diffs a new regulation or guidance against current policy and practice, comparing the new text with the current state, and produces a remediation plan. She passes the contract to the first command and the guidance to the second. Both results are drafts for attorney review, not legal conclusions.